**Got a 429 from the Claude API with no hint of how long to wait. Did a proxy strip something?** *I was told these errors always include a delay.*

Not necessarily, since the API itself can omit it. The delay comes in the `retry-after` header, a number of seconds to wait, and a retry sent sooner might fail. Some 429 responses don't include it, and the 429 for reaching your monthly spend cap never does.

Handle the missing case explicitly, as in this Python sketch that takes a dict of response headers:

```python
def wait_seconds(headers):
    value = headers.get("retry-after")
    return None if value is None else float(value)
```

A `None` result doesn't prove you hit the spend cap, but it's worth checking.